When editing a custom role in claude.ai to open up the Security posture page, there are two places to look on the **Admin permissions** tab. Partial access is chosen within the **Security posture** row, whose settings include **Can view** and **Can manage**; this row is unavailable if the organization is on a HIPAA-ready Enterprise plan. Full access, including turning the page off and on, comes from a separate row named **Owner access**.